"Already fails" is the label for the Claude API errors that apply from `limited` cloud sandboxes in Claude Managed Agents (beta) before December 14, 2026. It covers three groups: creating or updating an `mcp_oauth` vault credential with a `refresh` block, validating an `mcp_oauth` vault credential, and write operations on memory stores or memories. Every other restricted call begins failing in stages from that date. Move a restricted call out of the sandbox even when it still works.